A pooled group budget in Claude Enterprise is one shared monthly budget for a group. Its setup suggests an amount based on the group's recent usage. Admins with billing permissions then receive email alerts at four thresholds: 50%, 75%, 95%, and 100% of a budget. Anthropic gave these details in an article dated October 28, 2026.